# Briefing: What Gets Written Down About Risks and Decisions

Two frameworks in `stakeholder-update`, a skill in the product-management plugin of Anthropic's anthropics/knowledge-work-plugins repository, specify what a team should put on record.

**For risks: ROAM.** This framework sorts each risk into one of four states. A *Resolved* risk has stopped being a concern, and the record shows how that happened. An *Owned* risk is under someone's active management, so the record names that owner and the mitigation plan. With an *Accepted* risk, the team proceeds knowingly and without mitigation, which makes the rationale the thing to document. A *Mitigated* risk has been reduced to an acceptable level, and the record lists the actions taken.

**For decisions: the Architecture Decision Record (ADR).** Beneath a decision title come five sections. Status is Proposed, Accepted, Deprecated, or Superseded by another ADR. Context and Decision follow. Consequences sets out the positive results, the negative ones or tradeoffs accepted, and what the decision enables or prevents in the future. Alternatives Considered describes each other option and the reason for rejecting it.

The word Accepted appears in both frameworks in different roles: it is a risk category in ROAM and a status value in an ADR.

**Which decisions merit an ADR.** Despite the word "architecture," the skill's list reaches beyond technical matters. It names five kinds:

- strategic product decisions, such as market segment or platform support
- significant technical decisions, including architecture, vendor selection and build vs buy
- controversial decisions on which people disagreed
- decisions that constrain future options, such as choosing a technology or signing a partnership
- decisions that people are expected to question later